The Anthropic Terraform provider (in beta) reports four details when the API returns an error: the error's message, its type, the endpoint, and the request ID. To report a problem, open an issue in the provider's GitHub repository at https://github.com/anthropics/terraform-provider-anthropic/issues and put the request ID in the issue.